An audit horizon of, say, eight years is longer than the Compliance API can be counted on to cover. Activity metadata is kept for 6 years, and 6 years is also the default for transcripts of sessions on users' machines. A team with an audit or legal-hold horizon of that length should make archiving part of ingestion: each Activity Feed page and each local session transcript gets copied to the team's own storage when it is read.